**True or false: a self-test on MCP tunnels with Docker Compose**

Judge each statement about MCP tunnels on Claude Platform (research preview), then read the answer. The proxy is the `mcp-proxy` container, configured by `config/mcp-proxy.yaml`.

**1. Routes are written as a YAML list of entries.** False. `routes` maps each subdomain straight to an upstream URL:

```yaml
routes:
  echo: http://hello-mcp:9000
```

This entry sends the `echo` subdomain to the sample MCP server. You may replace it or add more keys.

**2. `tunnel_domain` is optional when routes are defined.** False. It is required, because route keys are bare subdomains and the proxy needs the domain to cut the suffix off an incoming hostname before the lookup.

**3. The listener on `:8080` uses plain WebSocket.** True. The inner TLS handshake is carried within that stream and uses your server certificate. Anthropic validates it against the certificate authority registered in the Claude Console.

**4. After a programmatic-access setup, you must revoke the Workload Identity Federation token.** False. The setup component authenticates with these tokens, which are short-lived, with a default of 1 hour. They expire automatically, and no revocation step exists after setup.

**5. The reference compose file runs `cloudflared` and `mcp-proxy` as root.** False. Both have `user: "65532:65532"`, together with `read_only: true`, `cap_drop: ALL` and `security_opt: no-new-privileges:true`.

**6. The images for those two containers are selected by a version tag.** False. They are pinned by SHA-256 digest.

**7. The reference file limits their logs.** True. It sets `max-size: "10m"` and `max-file: "3"`, and it also sets `restart: unless-stopped` and `stop_grace_period: 30s`.